Version 2.56.0 of the Anthropic Java SDK is the minimum for calling the Claude Files API through `client.files()` with no beta header. The Files API stores uploaded files so that messages can refer to them by ID, and it is out of beta. From that release onward, methods such as `upload`, `list`, `delete`, `download` and `retrieveMetadata` are called on `client.files()` without `files-api-2025-04-14`.